# Incident review: a report query that outlasted its programmatic tool call

**Setup.** An analytics service used `claude-opus-5-6` on the Claude API with programmatic tool calling, in which Claude's code runs in a code execution container (version `code_execution_20260120` or later) and pauses while the application runs each tool. The `query_database` handler had no time limit.

**Symptom.** A table lock stalled one query. The service replied late, and the response contained this block:

```json
{
  "type": "code_execution_tool_result",
  "tool_use_id": "srvtoolu_abc123",
  "content": {
    "type": "code_execution_result",
    "stdout": "",
    "stderr": "TimeoutError: Calling tool ['query_database'] timed out (no response after 270s).",
    "return_code": 0,
    "content": []
  }
}
```

A `code_execution_tool_result` block reports how a code run ended, and its `tool_use_id` is the `srvtoolu_...` ID of the code execution call. On a normal finish, the printed output is in `stdout`. Here `stdout` was empty, `return_code` was 0, and the failure was visible in `stderr`.

**Cause.** A pending programmatic call waits about 4 minutes for its result. After that, a `TimeoutError` is raised inside the running code. A supported model such as `claude-opus-5-6` receives the error through `stderr` and typically retries the call.

**Actions.**

* The handler now enforces its own timeout on tool execution.
* The long report query is split into smaller chunks.
* When the handler gives up, it answers right away with the error text as the result:

```json
{
  "type": "tool_result",
  "tool_use_id": "toolu_abc123",
  "content": "Error: Query timeout - table lock exceeded 30 seconds"
}
```

The running code receives that message as the tool's result and can handle the failure itself.